A graduate student sends Claude a long interview transcript and asks for a two-line summary. He had assumed that such a short answer meant very little work, and he wants to know what happens before the first word appears.

Claude does not begin writing immediately. It first preprocesses the input in three steps. It tokenizes the prompt, which means breaking the text into smaller units. It creates an embedding, a mathematical representation, for each token. Then it adds context based on the surrounding text. Only after those steps does it generate the output.

If the student's script sends the same transcript repeatedly, prompt caching is the relevant feature. It saves this tokenizing, embedding and context work in a cache so that Claude can reuse it. The transcript must match exactly, and the Claude Academy course on Google Cloud's Vertex AI says the cache lasts 5 minutes.